**Ask an engineer: "Our assistant's long answers crawl onto the screen"**

*Our writing assistant streams multi-page drafts from Claude Opus 5.5 through the Claude API. Users like the drafts but complain about watching them fill in. Would fast mode help, and would the drafts get worse?*

Two measurements hide inside the word "slow." Time to first token (TTFT) is the wait before any text shows up. Output tokens per second (OTPS) is the rate at which text is produced once generation is under way. Your users are describing the second one, and that is the number fast mode targets: as much as 2.5x the OTPS of standard speed. Had they complained about the pause before the first word, I would send you elsewhere, because the speed benefit does not apply to TTFT.

Streaming works in your favor. Fast mode is compatible with streaming messages, and a streamed response is where the higher token rate is easiest to see.

On draft quality, Claude Opus 5.5 in fast mode is still Claude Opus 5.5. What differs is the inference configuration it runs on, and its intelligence and capabilities are unchanged. Requests also go to the same Messages API endpoint, which is why zero data retention (ZDR) applies at either speed setting. The caveat on ZDR eligibility is that restrictions apply to Covered Models.

Price is where you give something up. Fast mode is billed at premium pricing, so it is a deliberate opt-in: in the Messages API you add `speed: "fast"` to each request that should have it. That lets you apply it to the long drafts people sit and watch while leaving other calls alone.